A construction firm renders Claude transcripts as HTML for its project leads, and blocks of angle-bracket markup break the layout. The affected sessions come from Claude Tag and the new projects experience.

In those two products, Compliance API transcripts (Claude Enterprise only) carry some Anthropic-added text between XML-style tags inside a `text` block. There are two tags to recognize:

* `<system-note>` wraps a note for Claude, for example how to handle the message or what changed in the session.
* `<session-context nonce="...">` wraps instructions and context for the session, such as a project's instructions and memory.

`<session-context>` normally starts the first `user` message and may fill it completely. Its closing tag carries the `nonce` attribute again, so a parser must expect that attribute there. Escape the markup and show the enclosed text, because people can type these tags too.